run-automation-suite is a skill included in the Testing plugin from the Claude marketplace. It runs local Appium test scripts against devices on Kobiton, a mobile testing platform. The skill guides the user through four stages: app upload, device selection, capability parsing and local execution. Its description says to use it for requests such as running mobile tests or validating an APK.